Hana runs automation for a museum's ticketing team. She wants one general setting for a whole group of tools from an MCP server, plus a separate setting for a single tool in that group.

The beta Messages API of the Claude Platform has a type for each level. `BetaMCPToolDefaultConfig` is the default configuration for tools in an MCP toolset. `BetaMCPToolConfig` is the configuration for one specific tool in an MCP toolset. Both have the same two fields, and both fields are optional booleans:

```
defer_loading: optional boolean
enabled: optional boolean
```

Hana writes her group-wide values as a `BetaMCPToolDefaultConfig` and her single-tool values as a `BetaMCPToolConfig`. Since `enabled` and `defer_loading` are each optional, either object can include one field, both, or neither, for example:

```json
{"enabled": false}
```